**Q: I said no to saving the portfolio, and the prep file is done. If I now ask for the stress tests in the same chat, I take it Claude will just run them?**

Yes. Under the `/pre-meeting` skill in Anthropic's Claude for Financial Advisors plugin, an advisor who hadn't agreed to the save and then asks for the analytics, or says yes after all, has given agreement. That holds because Claude's closing chat message already explained that the analytics need a saved portfolio in the portfolio analytics platform (for example BlackRock Advisor Center). The skill tells Claude to save the portfolio, run the analytics and fold them into the prep file already written.